**How to delete a user profile with curl on api.anthropic.com**

These steps remove a user profile through the Claude API's Delete User Profile endpoint, a beta endpoint, when calling Anthropic's host `api.anthropic.com` directly.

1. Change your application so that it no longer sends this profile's ID. Do this before the delete. For the effects that follow a delete, consult the User profiles guide.

2. Put the profile's ID, which begins with `uprof_`, in the shell variable `USER_PROFILE_ID`, and your API key in `ANTHROPIC_API_KEY`.

3. Send the request. The key travels as a bearer token in the `Authorization` header:

```bash
curl https://api.anthropic.com/v1/user_profiles/$USER_PROFILE_ID \
    -X DELETE \
    -H 'anthropic-version: 2026-10-21' \
    -H "Authorization: Bearer $ANTHROPIC_API_KEY"
```

4. Read the reply. A successful delete comes back with status 200 and a JSON body like this one:

```json
{
  "id": "uprof_011CZkZCu8hGbp5mYRQgUmz9",
  "type": "user_profile_deleted",
  "user_profile_id": "uprof_011CZkZCu8hGbp5mYRQgUmz9"
}
```

The `type` value `user_profile_deleted` marks the body as the result of a deletion. In this sample, `id` and `user_profile_id` hold the same profile ID.

The command above sets `anthropic-version`, which is one of three optional headers on this endpoint and takes a string. The other two are `anthropic-beta`, whose value is an array of `AnthropicBeta`, and `anthropic-workspace-id`, a string.